A founder building a recipe-planning app has a spreadsheet with two columns, "cost of what we send" and "cost of what comes back", and wants to know whether two are enough. On the Claude API, each model has five rates, all in USD per million tokens. A million tokens is written MTok, so $5 / MTok means $5 for every million tokens.

The five rates are base input tokens, 5-minute cache writes, 1-hour cache writes, cache hits and refreshes, and output tokens. The three cache rates cover writing a prompt prefix to the prompt cache or reading it back. Her spreadsheet should therefore have five columns per model. For Claude Haiku 4.5, the row would read $1, $1.25, $2, $0.10 and $5 per MTok, in that order.